**Q: Prompt caching and images in the Vertex AI course: which module?**

Both are in "Features of Claude", the sixth module of the Claude Academy course "Claude with Google Cloud's Vertex AI". That module has lessons on extended thinking, image support, citations and prompt caching. Caching gets the most room, with three lessons titled "Prompt caching", "Rules of prompt caching" and "Prompt caching in action". The module comes after Retrieval Augmented Generation and before Model Context Protocol, and it closes with a quiz on features of Claude.